# Pre-flight checklist for a `multiagent` update in Claude Managed Agents

Run through these five checks before you send a `multiagent` value in an agent update. The `multiagent` block lets an agent hand work to other agents, as subagents or in dynamic workflows. Claude Managed Agents is in beta (header `managed-agents-2026-04-01`), and some agent behavior differs on Amazon Bedrock.

**1. Read the stored type and compare it with yours.** You get a merge only if the stored block is `multiagent_20261001` and your update is `multiagent_20261001` too. Settings you leave out then survive, whether they sit at the top of the block or inside `subagents` or `workflows`.

**2. Look for `coordinator` on either side.** One occurrence is enough to switch off merging. If the stored block or your payload uses the `coordinator` type, your payload becomes the entire block, and anything you left out takes its default. Write out every setting you care about.

**3. Check each `predefined_agents` list for completeness.** Even during a merge, a list that you send takes the place of the stored list. Nothing is appended, so include the existing entries that should stay.

**4. Flag any setting whose `type` changes.** Sending a setting with a new `type`, such as `{"type": "disabled"}`, swaps out the stored setting. Fields you omit from it take defaults, and their earlier values are not carried over.

**5. Search the payload for nulls.** A `null` on one setting inside the block means "reset to default", which is different from "off". The default for `workflows` is on, so this Python argument enables dynamic workflows:

```python
multiagent={"type": "multiagent_20261001", "workflows": None}
```